# Mistaken assumptions about the Anthropic Terraform provider

**"The plan lists everything an apply will affect."** It omits one permanent effect. Destroying or replacing an agent archives all of that agent's deployments for good, and nothing in the plan says so. Pointing the deployments at a new agent in the same apply doesn't help, because Terraform destroys the old agent first by default.

**"A `moved` block can convert a workspace to the beta type."** A `moved` block gives a resource a new address without archiving it, but the type must stay the same. An attempt to change it stops the plan with `Unable to Move Resource State`. The `anthropic_beta_workspace` reference page on the Terraform Registry has the steps for going from `anthropic_workspace` to `anthropic_beta_workspace`.

**"We can swap the workspace's encryption key later."** An attached key can be neither detached nor replaced, so a different key requires a new workspace. The `provider_config` of an `anthropic_external_key` is also frozen as soon as any workspace uses the key. Grant Anthropic access to the key before attaching it.

**"Terraform always performs the key attachment."** When the provider block uses Claude Models on Google Cloud (Anthropic managed), Terraform applies the `anthropic_external_key` resource, and you then verify the key and attach it in the Claude Console.

**"Importing a telemetry destination drops its headers."** An imported `anthropic_beta_telemetry_destination` still has the request headers it sends to your observability platform, such as the platform's API key. Only the generated configuration lacks `headers_wo`, since the API never returns header values. Managing them in Terraform means setting `headers_wo` along with a new `headers_wo_version` in the same apply.